**How to Survey a Client Portfolio with the Dext Connector**

These steps use the Dext connector, which lets an accounting or bookkeeping firm ask Claude about its Dext practice data.

1. **Build the client list.** Ask Claude to list clients and apply a filter. The choices are health score, next deadline, managed status, product and accounting integration.
2. **Establish responsibility.** Ask who manages the clients on the list and who has access to them. Both belong to the portfolio features.
3. **Rank the data issues.** Request the active insights, which the data health features surface by severity, and review the workflow checks.
4. **Confirm critical accounts.** Before anything is filed, have the configuration of the PAYE, dividends, DLA and entertainment accounts verified.
5. **Set effort against the findings.** The capacity features report time spent at three levels: per client, per colleague and for the team as a whole. Asking for time by client allows the hours to be compared with the issues found in step 3.

The connector's client, practice and account tools, as named in its Claude marketplace listing, are:

```
client_list
client_managers
client_access
client_users
practice_users
organisations
get_client_activity
get_client_stats
list_insights
list_checks
list_flows
check_account_config
colleague_time_spent
submit_feedback
```